**Q: Doesn't an MCP tunnel need a Kubernetes cluster? We only run a few plain Linux servers, so I'd written it off for our Claude Enterprise organization.**

Kubernetes is one of two options. The tunnel stack, meaning the software you deploy for the tunnel, can run with Docker Compose on a Linux host or with Helm on Kubernetes. Your servers fit the Docker Compose route. Whichever setup you follow, it includes a test tool call.

The choice affects how you run later upgrades. Docker Compose commands run in the install's deployment directory, while Helm commands use `values.yaml` and, by default, the name `mcp-tunnel`. Your organization also needs access to MCP tunnels, which you request from your Anthropic account team. Access from the research preview doesn't carry over.